The MCP Steering Group is the combined body of three roles in the Model Context Protocol (MCP) project: Maintainers, Core Maintainers and Lead Maintainers. Two other roles that the project's Contributor Ladder defines, Member and Community Moderator, are not part of the Steering Group and sit outside it.